**About 30 rows, with no warning**

A result of roughly 30 rows from an Infor M3 search may be incomplete, since the search halts near that count and gives no notice, by the account of the Claude for Manufacturing plugin. The remedy is to request the data slice by slice, stopping only when a slice comes back with fewer rows. Details are in `shared/erp-connectors.md`, which the data-consolidate skill follows when it pulls from the M3 ERP.